**Managed Agents async tools: work continues during a wait**

With async tools, part of the Claude Managed Agents beta (header `managed-agents-2026-04-01`), the agent makes its tool calls from scripts. When one call is waiting on you, the agent doesn't pause. It carries on with other work. This matters for risky steps. If the agent has asked a person to approve a refund and nothing else blocks that refund, the money can be paid out before the person replies.